Silent failures worry the maintainer of a construction cost estimator on Claude Fable 5.1. If a bug edits a conversation's earlier messages, he'd rather see the call fail than have Claude continue from reasoning about old figures.

Such an edit makes thinking blocks fail the prefix check, which compares the `system`, `tools`, and messages before each block with what existed when Claude produced it. Left unset or `null`, `prefix_mismatch_behavior` lets the receiving model decide, and Claude Fable 5.1 may return either a 400 error or no error. Setting it to `"error"` makes the Claude API reject the request with a 400 error naming the first invalid block:

```python
thinking={
    "type": "adaptive",
    "block_binding": {"prefix_mismatch_behavior": "error"},
},
betas=["thinking-binding-controls-2026-08-01"],
```

This Python fragment includes the required beta header. The setting acts per request, so he sends it every time thinking is on; with thinking off it causes a 400 error.